**I'm building a lookup table of thinking modes for our older Opus deployments, 4.5 through 4.8. What goes in each row?**

All four share one behavior: they don't think unless the Claude API request sets `thinking`. They differ in which mode they take. Adaptive thinking (`type: "adaptive"`) lets Claude decide when and how much to think. Manual extended thinking (`type: "enabled"` with `budget_tokens`) is the legacy mechanism.

- Claude Opus 4.8 (`claude-opus-4-8`): adaptive only.
- Claude Opus 4.7 (`claude-opus-4-7`): adaptive only.
- Claude Opus 4.6 (`claude-opus-4-6`): either adaptive or manual extended thinking.
- Claude Opus 4.5 (`claude-opus-4-5-20251101`): manual extended thinking only. This model is deprecated on Anthropic-operated platforms.

Sending the manual form to Opus 4.7 or Opus 4.8 produces a 400 error, so keep it out of those two rows.